**Q: Which platforms have Claude's thinking in Managed Agents too, not just in direct Messages calls? Short list, please.**

Three platforms list thinking, Claude's reasoning before it answers, as available for both the Messages API and Managed Agents, each with all models:

- Claude API
- Claude Platform on AWS
- Claude Models on Google Cloud (Anthropic managed)

The other four supported platforms list it for the Messages API only: Amazon Bedrock, Amazon Bedrock (bedrock-runtime), Claude Models on Google Cloud (Google managed) and Microsoft Foundry. The two APIs also expose thinking differently. The Messages API has it on by default and takes a `thinking` field, while Managed Agents keeps it always on and gives the agent definition no such field.